To learn who is in a session and what the session is called, an application using the Zoom Video SDK for Windows queries the session object. The name, the unique ID and the password come back as `const zchar_t*` strings from `getSessionName()`, `getSessionID()` and `getSessionPassword()`. Remote participants arrive together in an `IVideoSDKVector<IZoomVideoSDKUser*>*` from `getRemoteUsers()`. The current user and the host are single `IZoomVideoSDKUser*` values from `getMyself()` and `getSessionHost()`. In the Zoom plugin's Windows API reference, this object is `IZoomVideoSDKSession`, fetched with `sdk->getSessionInfo()`.

```cpp
const zchar_t* name = session->getSessionName();
const zchar_t* id = session->getSessionID();
const zchar_t* password = session->getSessionPassword();
```